**Q: Before I ask our admins for access, what do I need in order to federate Azure workloads with the Claude API through Entra?**

Workload Identity Federation lets a workload swap a Microsoft Entra ID token for an Anthropic access token, and setting it up touches both Azure and Anthropic. Collect the following:

- An Azure subscription where you may assign managed identities, or configure Entra Workload Identity if you run on Azure Kubernetes Service (AKS).
- Permission to create one app registration and service principal in the Entra tenant, to serve as the shared Claude API audience.
- Your Entra tenant ID, which the Azure portal shows under **Microsoft Entra ID → Overview → Tenant ID**.
- Permission in the Claude Console to create service accounts, federation issuers, and federation rules for your Anthropic organization.